A compliance officer receives a draft policy fix, opens her team's list of outstanding regulatory gaps, and finds the entry exactly as it was. She wonders whether something failed, and how to leave a record that work was done.

Nothing failed. The `/policy-redraft` skill, in the regulatory-legal plugin of Anthropic's claude-for-legal repository, leaves the gap tracker untouched by design. It doesn't mark the gap closed, doesn't mark it in-progress and doesn't touch `notified`.

For a paper trail showing that a redraft exists, the policy owner or the user can add a resolution note to the gap entry. The time for that is when the redraft has been applied and approved, and the skill points to this command:

```
/regulatory-legal:gaps --close
```